A Clinical Trial Forecast run folder has three parts: `uploads/records/` holds ClinicalTrials.gov records, `uploads/docs/` holds documents, and `outputs/` receives results. The README for this Anthropic skill creates them with one command:

```
mkdir -p ~/trial-forecast/uploads/records ~/trial-forecast/uploads/docs ~/trial-forecast/outputs
```

A single record can be fetched with curl from `https://clinicaltrials.gov/api/v2/studies/<NCT id>?format=json`, where the NCT id is the trial's registry identifier.